**Q: I tried a few prompts on a newer Claude model and the answers felt better. Enough to switch?**

A few impressions won't settle it. Work through four steps:

1. Create benchmark tests specific to your use case. Having a good evaluation set is the most important step in the whole process.
2. Run the tests with your actual prompts and data.
3. Compare the models on accuracy of responses, response quality, and handling of edge cases.
4. Weigh the performance and cost tradeoffs.

The same process applies whether you're upgrading to a more capable Claude model or changing to a different one. Put most of your care into step 1, since the later comparisons run on that evaluation set.